**I'm assuming the Snyk Security plugin for Claude is meant for use while code is being written and reviewed with an AI assistant. Have I got that right?**

Yes. The Snyk Security listing in the Claude marketplace says that Snyk MCP, the name it uses for the integration, enables AI assistants to perform security scanning on four things: code, dependencies, infrastructure and containers. The stated purpose is to bring Snyk's security capabilities directly into an AI-assisted development workflow, so that vulnerabilities are identified and fixed proactively "during code generation and review." Both stages are named in the listing, so the intended use covers code as it is generated as well as code under review.